**Q: My team writes responses to Safety Cases. Do those disappear on the same schedule as the Transcripts?**

No, they're kept far longer. In a customer-owned storage bucket on Amazon S3 for Enterprise Frontier Safeguards (EFS, in beta), the setup file's lifecycle rules use two schedules.

Transcripts and Safety Case summaries expire after 28 days, and their earlier versions are deleted 3 days later. All other Safety Case files, which include your team's responses, expire after 2,555 days, or about 7 years. Each earlier version of those files is kept for the same 2,555 days, counted from when it stops being the current version.